**Only `Edit` and `Read` rules count in Claude Code file permission checks**

When Claude Code checks file permissions, it looks at `Edit` and `Read` rules and no others. A path rule naming `Write`, `NotebookEdit`, `MultiEdit`, or `Glob`, such as `Write(docs/**)`, is therefore never consulted. On finding one in settings files, managed settings, or the `--allowedTools`, `--disallowedTools`, or `--settings` flags, Claude Code leaves it in place and alters nothing else. From v2.1.210 it also warns (apart from `Glob` rules in `--allowedTools`) that the rule "is not matched by file permission checks".